A warehouse chat assistant on Claude Fable 5.2 builds its system prompt from a template that fills in the current time and a live stock count. Conversations keep losing earlier reasoning, though nobody wrote code to change history.

The template is the edit. Under preserved thinking on the Claude API, a `thinking` block's signature records the top-level `system` prompt, so re-rendering that prompt with per-request content such as a date, a counter or live state breaks the match. The same accidental result comes from drift in an SDK or domain-model round trip, where messages are converted to the app's own types and come back different from what was sent.

Both causes are tier 1, accidental. The fix is to remove the edit, since nothing about the product needs it: the developer sends the same system prompt on every request and replays earlier messages unchanged.